**`delete` on an External Storage takes effect at once**

`client.beta.organization.external_storage.delete` (Anthropic Python SDK, Admin API) immediately removes an External Storage, Anthropic's record of a customer-owned bucket in Enterprise Frontier Safeguards (beta). It works only when no workspace has ever used the record, so the status is `pending_configuration` or `available`. The returned object includes the `id`.

```python
import anthropic

client = anthropic.Anthropic()

deleted = client.beta.organization.external_storage.delete(
    "estrg_01SDCCSbTxrXDpWc1phhtcfK"
)

print(f"id: {deleted.id}")
```

Both your Google Cloud Storage bucket and Anthropic's grants remain in your project.